Nobody on a three-person team enjoys maintaining the bucket attached to their fantasy-sports commentary bot. One developer proposes letting Anthropic hold the data for that Claude API workspace and assumes the rest of the setup stays the same.

It doesn't. The workspace is on Enterprise Frontier Safeguards (EFS), a beta that provides Zero Data Retention (ZDR) for eligible organizations by writing Sealed Safety Data (encrypted prompts, responses and model reasoning) to storage that the customer owns. EFS requires customer-owned storage, so a workspace that stops using it leaves EFS. A workspace on Anthropic-managed storage isn't on EFS, because Anthropic stores encrypted copies of its prompts and responses.

To stay on EFS, the team keeps a bucket. If they leave, they delete the bucket's storage destination afterward where they can, and otherwise talk to their Anthropic account team before removing Anthropic's access.